# Decision guide: is my Claude Code conversation being saved?

Claude Code warns you when a conversation's transcript, its saved record, isn't being written or is filed somewhere you might not expect. Match the wording on screen to one of four cases.

**A command such as `/branch` or `/fork` says the conversation `isn't being saved`.** A copy is the thing to secure, and `/export` makes one.

**You see `Can't save this conversation` or `Can't save conversation to <folder>`.** Run `/export` before you exit. Next, look at the folder path in the message. When a file is blocking that path, move the file. When a broken symlink is blocking it, repair the symlink.

**The warning begins with `Transcript saving is off`.** Saving has been switched off, and the rest of the line gives the reason:

- `Transcript saving is off — CLAUDE_CODE_SKIP_PROMPT_HISTORY is set` appears when that variable is set.
- `Transcript saving is off — inherited CLAUDE_CODE_CHILD_SESSION marker` appears when the session inherited that marker.

**You see `This conversation is still filed under the worktree or folder that it left`.** This one is about where the conversation is filed. Claude Code prints a command along with the message, and running that command resumes the conversation.

| Wording | First action |
| :- | :- |
| `isn't being saved` | Run `/export` |
| `Can't save` | Run `/export` before exiting, then clear a blocked path |
| `Transcript saving is off` | Read which variable or marker is named |
| `still filed under` | Run the printed command |